The Admin API `sign_out` endpoint, in beta for Claude Enterprise, signs an organization member out everywhere. Before it can be called, the Primary Owner creates an API key with the `write:members` scope. The Primary Owner then calls:

```
POST /v1/organizations/users/{user_id}/sign_out
```

The call ends the member's sign-in sessions on every device without removing them from the organization. It can't be used on the Primary Owner, and the member is able to sign in again right after unless they are also removed from the organization or the identity provider.